At a planning meeting, an eighth-grade department head hears a proposal: since finding the author's argument is the hardest part of the upcoming lesson, students who are behind could skip it and answer simpler questions. He wants to know how Claude would be guided on the same choice.

The English language arts (ELA) reference of Anthropic's `k12-lesson-differentiation` skill takes the opposite position, under rule R2. It holds that a standard's most demanding element is "exactly what below-level students most need to encounter with supports — not the element to remove." Its examples of such elements are identifying an author's argument and writing a claim with evidence.

Following that rule, the below-level version of this lesson keeps the work of identifying the argument and adds supports around it. Every tier still addresses the original standard.